**When Claude Desktop clears out a Cowork project's old chats and tasks, do the artifacts get wiped too?**

It depends on where they came from. This cleanup happens when an organization deploys Claude Desktop with its own model provider and sets a period after which old chats and tasks are deleted. Artifacts that Claude made in a task stay. A chat's artifacts stay if you used them within that period. They also get up to 30 days longer in certain cases: while a scheduled task's run is overdue or still going, or after the last run of a scheduled task that is on either failed or started without one of its folders. That extension doesn't apply to a task in a paused project.